**My Claude API cache keep-alive call gets rejected, but the body is the same one that just succeeded, apart from `max_tokens: 0` and no `stream`. The original uses a beta feature. What am I missing?**

Compare the headers. A keep-alive request, which replays the previous request to refresh the 5-minute prompt cache, has to carry the original headers along with the body. If the first request sent an `anthropic-beta` header and the replay omits it, the beta-gated fields in the replayed body are rejected.

A script that saves only the JSON body loses that header. Store the headers beside the body and send both, including the same `anthropic-beta` value that the original request used.